**How does Claude for Government decide which seat tier a new person lands on when they join our organization?**

It checks three rules in order and uses the first one that applies:

1. The tier that one of the person's directory groups is mapped to.
2. The tier marked **New members start here** on the Tiers page.
3. The tier that has a **Limit** (an allocated number of seats), a free seat, and the lowest **Sort order**.

A group mapping therefore takes priority over the marked tier, and the third rule matters only when neither of the first two applies. Because rule 3 requires a Limit, a self-managed tier with no Limit set isn't chosen by it. Watch out for full tiers: if the mapped or marked tier is full, the person gets no seat, even when another tier has one free.